**Following GitHub organization connections in the activity feed**

Changes to an organization's connections with a version control system are captured by the Compliance API as two lists of connection objects, one from before and one from after. A connection names its provider in `type`, where the single listed provider is `"github"`, and gives the organization name in `org_name`. It may also include `org_id` and `metadata`, a map of string values. `GET /v1/compliance/activities` places these lists in a `ClaudeOrganizationSettingsUpdated` update of type `vcs_connections`.